**Steps of the PR review workflow example**

The "Complete PR review workflow" slash command, an example in the `advanced-workflows.md` reference of Anthropic's plugin-dev command-development skill for Claude Code, has four steps. Step 1 fetches PR details. Step 2 reviews files: code quality, whether tests exist, and documentation. Step 3 runs checks, verifying all tests passing, no merge conflicts, and CI/CD successful. Step 4 provides feedback and closes with a decision point:

```markdown
Would you like to:
1. Approve PR
2. Request changes
3. Leave comments only

Reply with your choice and I'll help complete the action.
```